# Design note: placing inspection around Claude Desktop on Claude for Government

**Proposal considered.** Route Claude Desktop through an agency-operated LLM gateway (a server that sits between clients and a model) and inspect requests there.

**Outcome.** The proposal cannot be built. Claude for Government doesn't support sending Claude Desktop through a gateway that the agency runs, and it issues no API keys for model requests. The product also has no built-in inline gate for content inspection or data loss prevention (DLP).

**How traffic actually flows.**

- *Model requests* go to the Claude for Government service, which proxies them to the model endpoint inside the FedRAMP High boundary. The service keeps metadata about each request and does not record content.
- *Connector calls* start in the desktop application, outside the sandbox virtual machine. The built-in Microsoft 365 connector and any administrator-added connectors contact their endpoints straight from the user's device, using the system proxy where one is configured.
- *Conversation content* remains on the user's device. The exception is any category chosen in **Telemetry content capture** on the Config page, which Claude Desktop also sends to the agency's own OpenTelemetry collector.

**Revised design.** Rely on the two inspection points that exist:

1. The agency's network proxy. Its view covers the traffic routed through it.
2. Claude Desktop's OpenTelemetry export. It reports tool name, connector, outcome, duration, and approval status for tool calls to the agency's collector, and it supports review after the call has taken place.